**Two Claude Code sandbox keys that trade security for compatibility**

Running the Claude Code sandbox in an unprivileged Docker container on Linux or WSL2, and giving sandboxed macOS commands access to the system TLS trust service, each call for a setting that lowers security. You can write either one in `~/.claude/settings.json`, `.claude/settings.json`, `.claude/settings.local.json`, or managed settings, though the project and local files carry limits. They sit at the top level of the `sandbox` object and are named `enableWeakerNestedSandbox` (the container case) and `enableWeakerNetworkIsolation` (the macOS case).

```json
{"sandbox": {"enabled": true, "enableWeakerNetworkIsolation": true}}
```